**What a K–2 literacy lesson must avoid and must use**

Guessing a word from a picture, from context or from its first letter is called three-cueing, and it is barred as a way to identify words in kindergarten to grade 2 lessons. Leveled and predictable texts are likewise excluded from phonics practice, where decodable text is required. Reading aloud counts as instruction, so the text has to be complex, rich in content and deliberately selected. Together these form the "Non-negotiables for K–2" in `references/ela.md` of the Claude for Teachers skill `k12-lesson-plan-creation`.